Devon is the first sales hire at a young software company. Finding prospects and writing first emails takes up his mornings, and he has little time left for the calls that move deals forward. He wants to know whether any comparable startup has handed that early stage to an AI agent.

One has, according to Anthropic's case study of Lindy, a platform for building AI agents. A SaaS (software as a service) startup used a Claude-powered Lindy agent for two jobs: identifying leads and personalizing initial outreach. The agent booked 40+ meetings monthly. The case study says this freed the startup's sales team to concentrate on high-value conversations and strategic account development. The 40+ figure comes from that single customer, and it falls under Lindy's go-to-market category, where agents handle initial outreach and qualification.